**NPM packages as stdio MCP servers**

An NPM package can serve as a stdio MCP (Model Context Protocol) server in a Claude Code plugin, meaning a local child process that communicates over stdin and stdout. The plugin sets `command` to `npx` and puts the package name in `args`. The plugin-dev mcp-integration reference illustrates this with the filesystem server:

```json
{
  "filesystem": {
    "command": "npx",
    "args": ["-y", "@modelcontextprotocol/server-filesystem", "/path"]
  }
}
```